**That backslash in `ca\.crt` looks like a copy-paste artifact. Can I delete it, and `base64 -d` too, from the Helm fingerprint command for our Claude Enterprise MCP tunnel?**

Keep both, since each is intentional:

```bash
kubectl -n mcp-tunnel get secret mcp-tunnel -o jsonpath='{.data.ca\.crt}' | base64 -d |
  openssl x509 -noout -fingerprint -sha256 | cut -d= -f2 | tr -d : | tr A-F a-f
```

The secret's key is named `ca.crt`, and the backslash escapes the dot in that name within the `jsonpath` expression. The selected value is base64-encoded, so `base64 -d` decodes the certificate authority (CA) certificate before `openssl x509` receives it.

Use this on release 3.0.0 or later, without your own server certificate. With your own, fingerprint the `ca.crt` of the CA that signed the deployed `tls.crt`. Before 3.0.0, ask your Anthropic account team.